**How to fill in the placeholders in the daily-brief preferences template**

The daily-brief quickstart in `anthropics/claude-quickstarts` builds a scheduled Claude Managed Agents agent that posts a weekday brief to Slack. Its template, `managed-agents/daily-brief/preferences.example.md`, contains placeholder Slack IDs, channel names, a GitHub login and a repository. They sit under three headings.

1. **Identify yourself under Reader.** Give your name, then replace the Slack user ID `U0456789123` and the GitHub login `your-login`. With these the agent finds pull requests that are waiting on you and threads that you have already answered. The next line describes what you act on. The template lists reviews and decisions waiting on you, incidents and their follow-ups, and people who are blocked.

2. **Choose one output channel under Destination.** The template reads:

```markdown
- Post to Slack channel `C0345678912` (#example-brief). Do not read it as a source.
- One post per weekday, titled "Daily brief, <weekday> <month> <day>".
```

Swap in the ID and name of the channel where you want the brief. The first line also keeps that channel out of the agent's reading, and the second sets the frequency and the title pattern.

3. **List the inputs under Sources.** Slack channels are listed by channel ID, and the bot must be a member of each one. The template's two entries are:

```markdown
- `C0123456789` (#example-support)
- `C0234567891` (#example-escalations)
```

Below them comes the list of GitHub repositories, where `example-org/example-repo` is the placeholder. In each repository the agent looks at open pull requests on which you are a requested reviewer or the author.